Settings for a podcast-hosting company's research bot are scattered: the model name sits in an environment variable, the tool list in a script, and the instructions in a shared document that nobody versions. The developer who inherited it wants one file that a reviewer can read from top to bottom.

The Field monitor quickstart for Claude Managed Agents shows that layout. The agent is defined in a single `agent.md` file. YAML frontmatter, the block between the `---` lines, carries the configuration keys `name`, `description`, `model`, `mcp_servers`, `tools` and `metadata`. The Markdown body underneath carries the agent's instructions. Shortened, the file begins like this:

```markdown
---
name: Field monitor
description: Scans software blogs for a topic and writes a weekly what-changed brief.
model:
  id: claude-opus-5-6
  effort: low
---

You track a fast-moving technical field.
```

The full file adds the remaining three keys above the closing `---`.